June 9, September 1 and November 9, 2027 are the tentative earliest retirement dates for the active Claude Fable and Mythos models on Anthropic-operated platforms, including the Claude API. Each date covers one pair. June 9 belongs to `claude-fable-5` and `claude-mythos-5`, September 1 to `claude-fable-5-1` and `claude-mythos-5-1`, and November 9 to `claude-fable-5-2` and `claude-mythos-5-2`. Anthropic words these as "not sooner than" dates, so they mark a lower bound.